The Session Join Pattern example for the Zoom Video SDK on Linux, part of the partner-built Zoom plugin in the anthropics/knowledge-work-plugins repository, carries one warning marked IMPORTANT. The SDK uses Qt/GLib internally to dispatch its events, so the bot must run a GLib main loop. A polling loop like the one below does not dispatch SDK events:

```cpp
while (running) { sleep(); }
```

With that loop in place of GLib's, callbacks such as `onSessionJoin`, which the bot's delegate implements to react to joining a session, will never fire.